Every bulk job in a restaurant chain's menu-translation dashboard is labelled "Job 1", "Job 2" and so on, because the developer numbers them by hand. A better label is already on the session's event stream. In Claude Managed Agents (beta), a dynamic workflow run, which an agent starts for work with many pieces, is announced by the `workflow_run.created` event.

That event carries four things: `workflow_run_id`, which starts with `wrun_`; `name`, written by the model or assigned by the server; `description`; and `phases`, the stages that the workflow declares. The dashboard can use `name` as the row title and the `wrun_` id as the key. It should hide the subtitle when `description` is `null`, which happens when the workflow gives none. The status column can wait for the status event that follows `workflow_run.created`.